An organization whose staff already have Google accounts at work can let them reach Claude with those accounts and have users provisioned automatically. The way to do this is to set Google Workspace as the identity provider for Claude single sign-on (SSO). Three kinds of Claude organization can use this setup: Team plans, Enterprise plans, and Console organizations that sit under a parent organization. Among them, only Enterprise plans and eligible Console organizations get SCIM provisioning; JIT provisioning is the alternative on Team.